`BetaManagedAgentsAgentToolsetDefaultConfigParams` holds toolset-wide defaults for a Claude Managed Agents agent in the PHP SDK. Setting its `permissionPolicy` argument to `BetaManagedAgentsAutoPolicy::with()` selects the `auto` policy, and the object is then passed as the toolset's `defaultConfig`. With `auto` in place, a tool call can pause for approval, and the application's event loop has to answer it. An unwatched run answers `deny`, and no run should answer `allow` to every pause. The code assumes SDK 1.0.0+.

```php
use Anthropic\Beta\Agents\BetaManagedAgentsAgentToolsetDefaultConfigParams;
use Anthropic\Beta\Agents\BetaManagedAgentsAutoPolicy;

$defaultConfig = BetaManagedAgentsAgentToolsetDefaultConfigParams::with(
    permissionPolicy: BetaManagedAgentsAutoPolicy::with(),
);
```